**Getting the Claude Desktop sandbox policy applied on an SSH host**

To clear a Claude Desktop SSH session's `overridden` status (sandbox policy not fully applied on the host), first find out where the host's Claude Code managed settings come from. Where a policy helper supplies them, the helper's output should include the sandbox settings from the organization's policy. Otherwise, edit the host's managed settings: delete any `sandbox` values that disagree with the policy, since the host's values win where the two differ, and give `parentSettingsBehavior` the value `"merge"`.